**Gaps in `user_profile.program_status_updated` coverage**

`user_profile.program_status_updated` is the Claude Platform webhook event for possible changes in a customer's Enterprise Frontier Safeguards (EFS) status, but some changes send no event. A platform that offers EFS needs a scheduled check for these:

* A change to `pending` because the platform marks a customer
* A decline of a user profile without EFS approval
* A change before the webhook endpoint is registered or while it's disabled
* A change whose last delivery retry fails
* A user profile's deletion